**Can PostHog ingest traces from Claude?**

Yes. PostHog, an all-in-one platform for building successful products, is among Anthropic's 19 partner platforms that accept Claude OpenTelemetry traces. Those traces record Messages API requests, tool uses and Managed Agents sessions, and they come from the Anthropic SDK, the Claude API, or both. For SDK tracing, you install the SDK and register a tracer provider. For API tracing, someone with Admin permission adds a destination in the Claude Console or with the Admin API. By default, spans use the Metadata only content mode, which carries identifiers, timing, status and token counts but no model prompts or responses.